# Code review: guardrails written before Claude Code's Code Mode

The change under review turns on Code Mode, the experimental Claude Code feature in which Claude writes JavaScript that makes tool calls. Existing `deny` and `ask` permission rules and `PreToolUse` hooks (hooks that allow or block a call before it runs) are still the way to control those calls, written under each tool's usual name, such as `Bash` or an MCP tool's name. Three gaps need fixing.

**1. The hook's shell check looks only at the start of the command.**

```javascript
function isPush(command) {
  return command.startsWith("git push");
}
```

In Code Mode, a `git push` in a folder named `app` can arrive as `cd 'app' && git push`, and this function returns `false` for it. Check each part of the command, as Bash rules do.

**2. File searches are checked only through `Bash`.** By default, code can search with the `Grep` and `Glob` tools and never run a `Bash` command. Add the same kind of check for them. A hook uses the matcher `Grep|Glob` and reads input such as `pattern` and the optional `path`. Listing both tools in `ask` rules requires approval, and listing them in `deny` rules removes them.

**3. A path is restricted with a `Grep` path rule.** Replace it with a `Read` deny rule, and confirm what `Read` rules cover:

```json
{
  "permissions": {
    "deny": ["Read(./secrets/**)"]
  }
}
```

**Remaining risk.** Bash rules match command text, so Claude can run a denied command in a form that the rule misses, whether Code Mode is on or off. Sandboxing provides limits that don't depend on command text.